**Q: I assumed the Waybill.ge plugin only lets Claude look up e-waybills that already exist. It can't create new ones, can it?**

It can. The Waybill.ge plugin, which links Claude to a company's financial systems in Georgia, is listed as able to both issue and track RS.GE e-waybills and e-invoices. Issuing means producing a new document, and tracking means following one. Both abilities apply to both document types, e-waybills and e-invoices, and the user makes the request in plain language. The read-only limit in the Waybill.ge listing is attached to a different group of systems: Balance.ge or 1C (OneSoft) accounting, QuickShipper deliveries, GeoNav vehicles and the supported bank accounts.